# Troubleshooting: Get artifact metadata (Claude API compliance endpoint)

These entries cover `GET /v1/compliance/apps/artifacts/{artifact_version_id}`, the Claude API compliance call that describes one artifact version.

**The response contains no artifact text.**
Nothing has gone wrong. This endpoint never includes the text. Request it from the sibling `/content` endpoint instead.

**You have two IDs and are unsure which one belongs in the URL.**
Look at the prefix. The path parameter `artifact_version_id` is a string that takes the tagged ID of the version, for example `claude_artifact_version_abc123`. A value such as `claude_artifact_abc123`, without `version` in it, is an artifact ID and does not belong in this path.

**You saved `id` from a response and planned to use it to repeat the lookup.**
The response carries both kinds of identifier. Its `id` field is the artifact ID (`claude_artifact_abc123`), and its `version_id` field is the artifact version ID (`claude_artifact_version_abc123`). Since the URL is built from a version ID, `version_id` is the field to keep for later lookups, even though the shorter name `id` looks like the obvious key.

**`size_bytes` does not equal the length you counted.**
Check what you counted. `size_bytes` is a number giving the size in bytes of the artifact content after UTF-8 encoding. A character count can differ from it, because UTF-8 uses more than one byte for characters outside ASCII. Encode the text as UTF-8 first and measure the bytes, and compare that figure with `size_bytes`.